Five microservices at a freight broker were built at different times, and each is pinned to a different Claude Opus version. An engineer is writing a shared helper that makes all of them return load details as JSON of one agreed shape, and she needs to know which versions the helper can serve.

The helper should use structured outputs, the stable Claude Platform feature in which Claude's response follows a JSON schema sent with the request. Seven Opus models support it:

- `claude-opus-4-5-20251101`
- `claude-opus-4-6`
- `claude-opus-4-7`
- `claude-opus-4-8`
- `claude-opus-5`
- `claude-opus-5-5`
- `claude-opus-5-6`

Any service pinned to one of these can keep its model. In the Python SDK, the helper takes the ID as `model` and hands the shared Pydantic class to `client.messages.parse` as `output_format`.